When `.version-manifest.json` exists, CI fails any pull request that has neither a changelog entry nor the `skip-changelog` label. Contributors don't edit `CHANGELOG.md` themselves, because release automation moves each entry there when it sets the version. An entry opens with a Conventional Commits subject like `fix(client): close the socket on timeout`, and migration notes or other Markdown can come after a blank line. Only a `!` makes it breaking, since footers in the body do nothing. According to the anthropic-sdk-typescript `CLAUDE.md`, the entry is a new file, named freely, in `.changelog/`.